A channel reset in the Claude Tag API (beta, Claude Enterprise organizations only) clears a Slack channel's settings while keeping its sessions and memory. You clear each setting apart from a reply mode, which can't be cleared. Should the request return `runner_pool_restricted`, send it again without the environment setting. Once reset, the channel inherits whether Claude is on. Claude Tag Bundles attached to the channel itself are a separate step: detach each Bundle to remove those attachments too.